Organizations that get good results from AI coding agents put their effort into building foundations instead of hurrying to deploy, according to Anthropic. The same company characterizes the change in developers' work as a move away from writing each line and toward guiding how the implementation is done. Both claims concern agentic coding, the category that includes Claude Code, and appear in the article "How to scale agentic coding across your engineering organization."